**Claude Desktop on 3P, plugins in `org-plugins`, sideloading blocked. Do our plugin MCP servers still work?**

They do. The managed Claude Code setting `disableSideloadFlags`, when deployed to a device through MDM, OS-level policy, or a managed settings file, stops the desktop app from passing the plugins it manages to Code and Cowork sessions on the user's machine. In Claude Desktop on 3P, MCP servers from plugins you deploy to the device's `org-plugins` directory stay available in both kinds of session, because the desktop app connects to those servers itself.

Older app versions behaved differently with this setting deployed. Local Code sessions failed at startup before Claude Desktop v1.37937.0, and local Cowork sessions failed at startup before v1.44121.0.